**"Script-Based Analysis" example (`commands/full-audit.md`)**

"Script-Based Analysis" is an example in Anthropic's plugin-dev command-development skill showing that a single Claude Code plugin command can execute several bundled scripts. Its frontmatter sets `allowed-tools: Bash(*)` and `model: sonnet`. Every script sits under its own bold label and receives the directory argument `$1` through inline bash, the `!` and backtick syntax:

```markdown
**Security scan:**
!`bash ${CLAUDE_PLUGIN_ROOT}/scripts/security-scan.sh $1`

**Performance analysis:**
!`bash ${CLAUDE_PLUGIN_ROOT}/scripts/perf-analyze.sh $1`

**Best practices check:**
!`bash ${CLAUDE_PLUGIN_ROOT}/scripts/best-practices.sh $1`
```

After the scripts, the prompt asks Claude to analyze all results and create one report.